**I keep seeing "Revealed" in the Claude marketplace. What is it, and who is it meant for?**

Revealed appears in the Claude marketplace under the tagline "Always-on sales intelligence for healthcare." Its listing describes it as an always-on account intelligence layer, which means a supply of information about the accounts a company is trying to sell to. The intended users are commercial teams selling into healthcare and life sciences. Once it is connected to Claude, Revealed's account and signal data becomes available inside Claude, and the listing names Sales, Marketing, and RevOps teams as the people who use it. Using the connector requires a Revealed account.